**Questions about memory stores in Managed Agents sessions**

These answers cover the `memory_store` resource in the session object returned by the Claude API's beta Create Session endpoint (`POST /v1/sessions`). A memory store is mounted into the session's container as a filesystem path.

*Can a session use a store from another workspace?*
No. The store named by `memory_store_id`, an ID of the form `memstore_...`, must belong to the caller's organization and workspace.

*I renamed the store. Why does the session still show the old name?*
The resource's `name` is a snapshot made when the store was attached, and later edits to the store's name do not propagate to it. The `description` is captured at attach time as well.

*Can I choose where the store is mounted?*
The `mount_path` field is output-only. It is derived from the store's name, giving a path such as `/mnt/memory/user-preferences`.

*How do I tell the agent what to do with the store?*
That is the role of `instructions`, which is guidance belonging to a single attachment. The text is rendered into the memory section of the system prompt.

*How long can that guidance be?*
The maximum is 4096 characters.

*Does the agent see the store's description?*
Yes, the `description` is rendered into the agent's system prompt. It describes the store itself, while `instructions` tells the agent how to use the store in this attachment.

*What appears when the store was never given a description?*
The `description` field is then an empty string.